Priya manages a small web agency and does not program. She wants Claude to stay within certain limits when it works on client projects, but she has no way to write scripts that would enforce those limits. She is looking for something she can set up with plain text.

Hookify fits that need. It is a plugin in the Claude marketplace, listed under the Claude settings category, and it comes from a developer in the Verified tier. With Hookify, a user creates custom behavioral guardrails for Claude, meaning rules about what Claude should not do, and those rules live in simple markdown files. No code has to be written. Priya can add it from its marketplace page with the "Add to Claude" button and then define her limits as markdown rules.